ADX Studio is Netomi's Agentic Digital Experience product, and ADX is the short form of that phrase. It enables a brand's whole website to adapt to each customer as they browse while staying inside the brand's policies. Puneet Mehta, Founder and CEO of Netomi, calls ADX a new category. In his description of ADX Studio, "the enterprise sets the direction, and the experience takes shape around each customer as they explore."